An engineering manager, Kenji, has just taken over a team and wants to understand how its payments repository is laid out before his first planning meeting. He has no feature to build and no bug to fix. He only needs an overview.

The explore subagent in Claude Code fits. A subagent is an agent separate from the main one in the session, and this one can be run without being in plan mode. That option suits anyone who wants a general summary of the codebase and doesn't intend to make changes afterward.

Plan mode, entered with Shift + Tab, is aimed at working out how to tackle an implementation and produces a plan of action. Kenji has nothing to implement, so he leaves plan mode off and runs the explore subagent on the repository.